A stargazing companion app built on Claude has a handful of eval failures about meteor showers that defy explanation. The prompt holds the facts, the model reached them, the grading looks fair, nothing errored, and the cases fail on every rerun. The developer is inclined to label them "missing content" just to finish the tally.

The `/claude-api hillclimb` workflow, which tunes an app against a fixed eval, advises against that. Its stall analysis has five root-cause buckets: artifact gap, grader disagreement, harness/infra, structural and variance. A failure fitting none of them is itself a signal: the artifact being tuned, here the prompt, may not be the bottleneck for that slice of cases. The right response is to leave these failures unbucketed and offer a change of target, rather than sending them into another content round under a wrong label.